A developer of an insurance-claims drafting tool copied a table of "models that may decline" from a colleague's project on Microsoft Foundry (hosted on Anthropic). The drafting tool runs on Microsoft Foundry (hosted on Azure), so the table overstates the coverage.

The table describes classifier refusals: responses with `stop_reason` set to `refusal`, returned when a safety check declines a request. On Microsoft Foundry (hosted on Azure), they are available in the Messages API on just five models: Claude Opus 5.5, Claude Opus 5, Claude Sonnet 5.6, Claude Sonnet 5.5 and Claude Haiku 5.5. The Anthropic-hosted option also lists Claude Fable models, Claude Mythos models and Claude Opus 5.6, none of which the Azure-hosted list includes.

The developer should trim the table to those five and have the tool check `stop_reason` before it reads content. On Claude Haiku 5.5, only client-side fallback or the tool's own retry works.